**Q: The model is hardcoded in the Claude Cookbook memory notebook, right? I assume I have to edit the Python to run it on something else.**

A: No edit is needed. The notebook (published May 22, 2025) defaults to Claude Sonnet 4.6 through the alias `claude-sonnet-4-6`, chosen so that it gets automatic updates, but an environment variable named `ANTHROPIC_MODEL` takes priority whenever it is set:

```python
import os

MODEL = "claude-sonnet-4-6"
if os.getenv("ANTHROPIC_MODEL"):
    MODEL = os.getenv("ANTHROPIC_MODEL")
```

Set `ANTHROPIC_MODEL` before running the setup cell and `MODEL` takes that value. Leave it unset and the default stays in place. The setup cell prints the outcome so that you can confirm it; with the default, the line reads `✓ Using model: claude-sonnet-4-6`.